`response.model` in the Python SDK names the Claude model that actually answered a request sent through client-side fallback, the beta middleware that retries refusals on other models. The response also carries `fallback` blocks, which mark the handovers from one model to another. Server-side fallback reports both things in the same way.

```python
response = client.beta.messages.create(
    model="claude-opus-5-5",
    max_tokens=1024,
    messages=[{"role": "user", "content": "How do I prevent buffer overflows in C?"}],
)
print("Served by", response.model)
```

In this call, `client` is an `Anthropic` client created with `BetaRefusalFallbackMiddleware`.